Claude Sonnet 4.6 and Claude Opus 4.6 still accept extended thinking (type `"enabled"` with `budget_tokens`), though it is deprecated on both. Each model also supports adaptive thinking and effort. They diverge on the `interleaved-thinking-2025-05-14` beta, which exists to let Claude think between tool calls. Claude Sonnet 4.6 interleaves with it, but that use is deprecated and adaptive thinking should be used instead. Claude Opus 4.6 is unaffected by the beta and interleaves only under adaptive thinking.